Nagging doubt is the only reason a developer of a board-game rules helper wants to keep testing. Her search across Claude models and effort levels on the Claude API has settled on a winner, and nothing untested is projected to cost less. Still, she would like to run three more combinations for peace of mind.

In an eval-driven cost-reduction search, that exploration is the model×effort walk, and each model-and-effort combination is a cell. Once no unprobed cell projects under the incumbent's cost and the extension trigger is quiet, the walk is over, and she should not keep probing "to be sure". There is one sanctioned way to buy information outside the walk: the declared quality-reference cell, a cell named as the search's reference point for quality. She spends her extra eval run on that cell and keeps the incumbent, her best configuration so far, as the walk's answer.